`Diagnostics` is the request setting for cache diagnostics in the Claude C# SDK. It is written with a target-typed `new()` and a `PreviousMessageID` value:

```csharp
Diagnostics = new() { PreviousMessageID = ... }
```

The `...` marks where the previous message's id goes. Cache diagnostics is non-beta, so it is used through `client.Messages.*`. Two other types come up when writing code for this feature: `CacheControlEphemeral` and `ContentBlockParam`.